An application that chooses among Claude models may need to know in advance which ones can take the web search tool. There is no need to send a request with the tool to find out, because the Models API publishes the answer among each model's capabilities. Look under server tools: the field to read is `capabilities.server_tools.web_search.supported`.